A furniture retailer's support bot sends its product handbook and policies to Claude with every customer message. The developer notices that even a one-word question takes a while, because the same long prompt is read again on each Claude API call.

The first lever for this shape of wait is prompt caching, which reuses an unchanged opening part of the prompt. The developer puts static content first, so the handbook and policies come ahead of the cache breakpoint, the point where the cached part ends. Anything dynamic above that breakpoint, such as the customer's name, makes the cache read cold.

After caching, the next step is cutting input tokens: trim or defer whatever the task doesn't use. Prompt length matters when judging the result. On a short prompt, the gain in seconds can be too small to see, even where the cost saving is large.